The finance lead at a used bookshop marketplace notices premium-priced usage on a cataloging job that nobody meant to accelerate. The job moved from Claude Opus 4.6 to Claude Opus 5.6 on Claude Models on Google Cloud (Google managed), and the developer changed only the model ID.

A forgotten `speed: "fast"` setting explains it. That setting requests fast mode. Claude Opus 4.6 can accept it and run at standard speed, so the line could sit in the code unnoticed. Wherever Claude Opus 5.6 has fast mode, which includes both the Anthropic managed and Google managed versions of Claude Models on Google Cloud, the same requests are billed at premium prices. Where Claude Opus 5.6 lacks fast mode, the setting returns an error instead.

To stay at standard speed in the Messages API, the developer removes `speed`, plus the `fast-mode-2026-02-01` beta header if the code sends it.